**Picking up after the laptop lid closes**

Diego, a field sales manager, uses a desktop agent that follows incoming customer emails. His laptop goes offline on trains, and the agent's developer has been comparing timestamps to guess what arrived in the gap.

In the Model Context Protocol (MCP) Events extension (SEP-3415, created 2026-10-05, for protocol revision `2026-07-28` and later), event occurrences carry a `cursor`. It lets a client resume after a disconnect. The cursor is opaque and defined by the server, so the developer should not try to interpret its contents.

Resuming does not guarantee a full history. Replay is optional per event type, so some event types will not return what was missed. When events were skipped, `truncated: true` signals it, and the agent can use that flag to warn Diego that some emails did not come through.